**Emergency votes during MCP hard freeze**

Emergency votes decide on changes to the Model Context Protocol (MCP) specification during hard freeze, which starts 1 month before release. SEP-3398, a process proposal accepted 2026-10-14, lets them take place and conclude outside the Core Maintainer review window. The primary release manager may shorten the usual seven-day voting period when needed, provided all eligible Core Maintainers are notified of the deadline and the reason. The threshold does not drop: more than half of all eligible Core Maintainers must vote in favor.